**We already have an Admin API key for our Anthropic organization. That should be enough to manage federation issuers, right? At least for the read-only calls?**

No. The Federation Issuers endpoints in the Claude API do not accept Admin API keys, and that applies to the two GET calls as much as to the ones that change something. Creating, listing, getting, updating and archiving a federation issuer all require an OAuth access token with the `org:admin` scope. You can obtain that token by running `ant auth login --scope org:admin`, or through a workload identity federation rule. Use it in place of the Admin API key for any request under `/v1/organizations/federation_issuers`.